**What does S3 Inventory need from a replacement bucket key?**

*I'm preparing a new KMS key for our Enterprise Frontier Safeguards bucket on Amazon S3. Our IAM roles came from our own tooling. Someone mentioned daily inventory reports, and I don't see where they fit.*

They depend on the key policy. The new key's policy has to let Amazon S3 call `kms:GenerateDataKey` so that S3 Inventory can deliver its daily reports. The key policy in your setup file already does this, so use it as the model. After that, set the bucket's default encryption to the new key, naming it by its key ARN. Check too that the key meets the bucket key requirements for setups built with your own tooling. Enterprise Frontier Safeguards on Claude Platform is in beta.